**Q: `/big-bets` in Claude Code: which plans? We're Enterprise, so I assume everything's included.**

Enterprise doesn't include it. The `/big-bets` command in Claude Code breaks down this way for people who sign in with a claude.ai account:

- Pro: not available
- Max: available
- Ultra: available
- Team: available on Premium seats
- Enterprise: not available

So an individual on Max or Ultra can use the command, while someone in a Team organization needs a Premium seat to get it. Pro and Enterprise are the two plans without `/big-bets`. If you authenticate through a cloud provider or an Anthropic Console API key, this plan list doesn't apply to you, because plans determine features only for claude.ai sign-ins.